Picture a literary-analysis tool that attaches the same lengthy background material to every question it sends to Claude, or a chat that continues over many turns. Much of each request repeats what an earlier request already contained. The same is true of prompts packed with examples and of repetitive jobs driven by one unchanging set of instructions. Such requests become significantly faster to process and cheaper when the API can pick up from a prefix it has already handled. The Claude Platform feature that provides this is prompt caching.